# Code review: a gateway that receives MCP event webhooks

The pseudocode below handles webhook deliveries under SEP-3415, the MCP Events Extension (created 2026-10-05, status Final). All helper names are placeholders.

```
on POST:
  event = parse(body)
  route = routes.lookup(header "X-MCP-Subscription-Id")
  if route is missing: return 410
  if seen(event.eventId): return 200
  process(event)
  verify(header "webhook-signature")
```

**Verification runs last.** The signature check MUST come before processing. The `X-MCP-Subscription-Id` header carries the subscription `id` so that the gateway can choose the correct secret before it parses the body. Read the header, select the secret, verify, and then parse.

**There is no age check.** Deliveries with a `webhook-timestamp` older than 5 minutes SHOULD be rejected.

**The duplicate check is too wide.** `eventId` identifies the upstream event, and the same value can legitimately arrive on two subscriptions. Both deliveries have to be processed, but this code drops the second. Deduplication by `eventId` MUST be scoped to the subscription. To filter retries, the gateway SHOULD deduplicate on `webhook-id`, which names the message. A retry reuses that header while the timestamp and signature change, so neither of those two can serve as the key.

**A missing route returns `410`.** That status tells the server not to retry, yet an unknown `id` may only mean that the subscribe response has not reached the gateway. For events and for `gap` or `terminated` envelopes, the handler SHOULD answer `503` or `425 Too Early` so that the server redelivers. The secret comes from the client, so even the first delivery is verifiable.

**`verification` needs its own branch.** On a first subscribe, the envelope with `"type":"verification"` always arrives before the gateway has been given the `id`. The retry advice does not apply to it. The endpoint echoes its `challenge` in a `2xx` body.